Data is retained under the standard policy when an application has Claude's Messages API connect straight to a remote Model Context Protocol (MCP) server by passing `mcp_servers` and an `mcp_toolset`. Zero data retention (ZDR) is not an option for that feature, because it is not eligible. The feature in question, still in beta, is called the MCP connector.